Dispatchers at a courier firm chat with an assistant built on the Messages API and Claude Opus 5.6. Before every request, the developer's code regenerates each old "Current time: 14:05" note with the present clock time, and some requests now fail with a 400 error.

Those notes are turn-scoped system messages: `role: "system"` entries with `clear_at: "next_user_message"`, in beta behind the `mid-conversation-system-clear-at-2026-08-21` header. After a later user message arrives, a note is cleared and renders nothing, yet it still belongs to the history. Store it as first sent and resend it verbatim. Dropping it, altering when it clears, or rebuilding it from current state, such as a new timestamp or token count, counts as an edit. On models with preserved thinking, that edit makes all later thinking blocks fail the prefix check, which can produce the 400. Send the current time as a new note after the newest user message.